Claude Managed Agents, a beta feature enabled by the header `managed-agents-2026-04-01`, hands files to an agent in two moves. The developer uploads the file through the Files API, then mounts it in the sandbox that belongs to the session, where the agent can read and process it. Amazon Bedrock is the exception: Managed Agents sessions on that platform receive their files without going through the Files API.